**We investigated a Safety Case and found nothing wrong. How small can the response JSON be?**

Four fields are enough. In Enterprise Frontier Safeguards (beta), a response file reports your findings on a Safety Case:

```json
{
  "schema_version": 1,
  "case_id": "rvc_01Hq3Zt8KpWv5NcR2yLbXs7D",
  "submitted_at": "2026-11-25T16:02:10Z",
  "determination": "no_violation"
}
```

All four are required. `schema_version` accepts only the number `1`. `submitted_at` is an ISO 8601 time with an offset, such as `Z`. `determination` is `violation` or `no_violation` and covers the Safety Case as a whole.

Just two other fields are allowed: `policy_categories`, which needs one to four values with `violation`, and the optional `verdicts`. Adding anything else makes the file invalid.